`~/.claude/` holds your user-level Claude Code configuration on your machine, outside the repo, and these parts of it don't carry over to cloud sessions: `~/.claude/CLAUDE.md`, `~/.claude/skills/`, `~/.claude/agents/` and `~/.claude/commands/`. Plugins enabled only through the user-scoped `enabledPlugins` setting in `~/.claude/settings.json` are left behind as well. For skills, agents and commands, commit them to the repository's `.claude/` directory instead. Cloud sessions also automatically load the skills you enable on claude.ai.